Targeting Claude 4 or a later model means that the right text editor tool `type` on the Claude API is `text_editor_20250728`. For a model that predates Claude 4, the matching `type` is `text_editor_20250124`. Selection here follows the model generation, which differs from tools such as web search, where the choice of version follows the capability that you need.